Every new report page that data scientist Oleg publishes from Claude Code goes to the same eight teammates, and he is tired of granting access person by person.

On Team and Enterprise plans, a shared folder handles this. The pages are Claude Code artifacts, interactive web pages hosted on claude.ai, and Oleg can move one into a folder that he owns or is an editor of. He makes the move from the Artifacts page at claude.ai/artifacts, which is available to him if he can use claude.ai chat.

After the move, everyone with access to that folder can open the artifact. The folder also carries editing rights: its owner and its editors can change the artifact. Before moving a report that only he should alter, Oleg should check who the folder's owner and editors are.